A specialty coffee importer keeps its purchasing plugins in one marketplace and manages access through that marketplace's default. Last month a developer switched off the green-bean pricing plugin alone. Now it should follow the default again, and the developer is about to copy the default's value onto it by hand.

Removing a setting is the right move here. In the Claude Enterprise Plugins API, an installation setting controls who can use an organization-owned plugin. A plugin can inherit its marketplace's default. Once someone sets the plugin's organization-wide value, for example to `not_available`, the plugin has a setting of its own.

To return it to the marketplace default, remove that organization-wide setting with `DELETE /v1/organizations/plugins/{plugin_id}/installation_settings/{target}`, using an Enterprise Admin API key with `write:plugins`. Group settings are separate: a group's setting overrides the organization-wide value for its members.